OpenTelemetry export is configured in Organization settings > Data and privacy for a Claude Team organization. It applies to the unified Claude experience (Chat and Cowork unified), in which a chat moves into a cloud session when a task needs one. If the organization has set up the export, a chat's cloud session sends the same events as other cloud sessions.